**Bringing a large result file back from an SSH machine to your computer**

A large file sitting on a server you use with Claude Science can be brought to your own computer: Claude copies it from the machine to a folder you've added from that computer. Moving files between the chat and the machine is possible as well, and so is exporting the analysis. These abilities belong to Claude Science's SSH connection, and each one requires version 19.9903 or later of the Claude desktop app.